# Worked Example: Scoring a CLAUDE.md File out of 100

The claude-md-improver skill belongs to the CLAUDE.md Management plugin, found in `plugins/claude-md-management` of the `anthropics/claude-plugins-official` GitHub repository. Its `quality-criteria.md` file supplies the rubric applied here to an imagined CLAUDE.md file.

The reviewer first reads the file completely, then cross-references it with the real codebase, and then scores each criterion.

**Commands/Workflows.** The imagined file lists basic commands and describes no workflow, which matches the 10-point level. Having most commands with some context missing would have earned 15. The full 20 needs all essential commands documented with context: build, test, lint and deploy commands, a clear development workflow and common operations. Lower down, few commands with many missing earn 5, and no commands earn 0.

**Conciseness.** The file is mostly concise with some padding, so it also gets 10. The top score of 15 goes to dense, valuable content in which each line adds value, with no filler, obvious information or redundancy with code comments. Being verbose in places brings 5, while mostly filler or restated obvious code brings 0.

Suppose the other four criteria come out as shown:

| Criterion | Maximum | Score |
|---|---|---|
| Commands/Workflows | 20 | 10 |
| Architecture Clarity | 20 | 15 |
| Non-Obvious Patterns | 15 | 5 |
| Conciseness | 15 | 10 |
| Currency | 15 | 15 |
| Actionability | 15 | 10 |
| Total | 100 | 65 |

Three steps remain. The reviewer calculates the total of 65 and assigns a grade, lists specific issues such as the absent workflow and the padding, and proposes concrete improvements.